**Runbook: anomaly alerts on Cowork connector metrics**

*Scope.* This applies to organizations that run Cowork sessions in the cloud, meaning in Anthropic-managed environments instead of on the user's machine, and that alert on Claude Enterprise Analytics API connector numbers.

*Alert: `connectors_used_count` jumps at November 9, 2026.* This user activity field, found in `cowork_metrics` and `chat_cowork_unified_metrics.sessions`, counts the successful connector calls made in cloud sessions. Dates before November 9 leave most of those calls out, so the count steps up even when use is unchanged.

*Alert: `connectors_used_count` dips on the latest day.* The most recent available day can be low until the next day's data arrives. Look again after that.

*Alert: distinct or unclassified counts jump at December 14, 2026.* Before that date, three numbers miss most connector use in cloud sessions: `distinct_connectors_used_count` in user activity (the same two objects), and `distinct_user_count` and `unclassified_call_count` for each connector in connector usage. All three can rise on December 14 without any change in use.

*Alert: read or write calls drop at December 14, 2026.* `read_call_count` and `write_call_count` can fall because some calls move to `unclassified_call_count`.

*Alert: a user has connector calls but zero distinct connectors.* That combination is possible on a single day for dates before December 14, 2026.

*Action for the date-linked alerts.* Earlier dates are not restated, so the older values will stay as they are. Do not compare totals from one side of November 9 or December 14 with totals from the other, and start a fresh alert baseline on each date for the fields it affects.